**Decision guide: choosing hosts and paths for a Claude Tag credential**

A credential in a Claude Tag Bundle has two matching lists, `allowed_hosts` and `path_prefixes`. These choices apply to the Claude Tag API, which is in beta for Claude Enterprise organizations only.

**One host or many?** List `api.example.com` when Claude calls exactly that host. Choose `*.example.com` when subdomains at any depth should match. The wildcard excludes the bare `example.com`, which needs its own entry.

**Is the entry allowed?** The API refuses:

- IP addresses, dotless names, hosts written with a scheme or port, and `*` alone
- wildcards that span unrelated owners, such as `*.com` or `*.github.io`
- hosts that no credential can reach, for example one of Anthropic's own
- a host or wildcard that overlaps a block entry for port 443 in any of your Bundles, even when the overlap involves only certain methods or paths
- the path prefix `/` alone, or a prefix that doesn't begin with `/`

**All paths or some?** An empty list matches everything, and JSON `null` is saved as an empty list. Prefixes compare as text, so `/v1/data` includes `/v1/data-2`. Add the trailing slash, `/v1/data/`, to match only what lies under it; `/v1/data` itself then falls outside. Either way, limit the secret at the service, because its permissions aren't replaced by prefixes.

**Will the credential reach this traffic?** Acceptance of a host doesn't guarantee it. Credentials never apply to requests that domain entries don't cover. In an environment that Anthropic hosts, requests to GitHub and requests from Claude's fetch tool belong to that group.